On Amazon Bedrock, a self-hosted Claude Managed Agents server finds newer models through the provider's model list, so losing access to that list breaks discovery. The symptom is a refused agent save with the message `model is not supported`. When `inference.provider` is `bedrock` and the list seems unreadable, review the permissions for listing models first, and then confirm the value of `inference.list_models` in the server's settings.